**Q: What happens when our git server is down? Our managed settings install a hook plugin from it for Claude Desktop on 3P, and I figured sessions would refuse to start or at least show an error.**

Neither happens. If Claude Code can't clone the plugin's marketplace, the session continues without the plugin and its hooks, and nothing in the conversation mentions it. When the git server never answers, the first message is delayed by about two minutes, or less if you set `CLAUDE_CODE_SYNC_PLUGIN_INSTALL_TIMEOUT_MS`.

For a hook that has to run even when the clone fails, write it under the `hooks` key of the Claude Code managed settings instead of shipping it in the plugin. The same goes for a hook that users must not be able to change. Put its scripts on the device, where users can't edit them.